**How to write the frontend for In-Client OAuth in a Zoom App**

These steps follow the In-Client OAuth example in the zoom-apps-sdk skill of the partner-built Zoom plugin, found in Anthropic's knowledge-work-plugins repository. In-Client OAuth shows a popup inside Zoom with no redirect, and the example recommends it for subsequent authorizations. The initial install from the Marketplace uses a web redirect instead, which opens a browser and returns.

1. Import the SDK and configure it before doing anything else, declaring three capabilities and version `'0.16'`.

```javascript
import zoomSdk from '@zoom/appssdk';

await zoomSdk.config({
  capabilities: ['authorize', 'onAuthorized', 'getUserContext'],
  version: '0.16'
});
```

2. Ask the backend whether authorization is still valid. If it is, show the app and stop. The backend answers positively only when session tokens exist and their `expires_at` is still ahead of `Date.now()`.

```javascript
const response = await fetch('/api/auth/status');
const { authorized } = await response.json();
if (authorized) {
  showApp();
  return;
}
```

3. Register the `onAuthorized` listener BEFORE calling `zoomSdk.authorize()`. The listener takes `code` and `state` from the event and posts them as JSON to the backend token endpoint.

```javascript
zoomSdk.addEventListener('onAuthorized', async (event) => {
  const { code, state } = event;
  const response = await fetch('/api/auth/token', {
    method: 'POST',
    headers: { 'Content-Type': 'application/json' },
    body: JSON.stringify({ code, state })
  });
  if (response.ok) {
    showApp();
  } else {
    showError('Authorization failed');
  }
});
```

4. With the listener in place, fetch the challenge and start authorization.

```javascript
const challengeResponse = await fetch('/api/auth/challenge');
const { codeChallenge, state } = await challengeResponse.json();
await zoomSdk.authorize({ codeChallenge, state });
```